**`session.thread_status_terminated` and `session.thread_status_rescheduled` (Managed Agents on Amazon Bedrock, beta)**

`session.thread_status_terminated` reports that a session thread has terminated and will accept no further input. `session.thread_status_rescheduled` reports something milder: the thread hit a transient error and is retrying automatically. Each event is written to the thread's own stream, and when the thread is a child thread, it is also cross-posted to the primary stream. Both can appear in the response of `GET /anthropic/v1/sessions/{session_id}/events`, the List Events endpoint.